Two crates go into a Rust project that talks to Claude through Amazon Bedrock, and each one is added with feature flags. `tokio` gets `macros` and `rt-multi-thread`, while the Anthropic SDK crate, `anthropic`, gets `bedrock`.

```bash
cargo add anthropic --features bedrock
cargo add tokio --features macros,rt-multi-thread
```

Installing them is not enough when the target is a Claude model numbered 4.6 or lower. For those, the client also needs its `anthropic-version` header set to `bedrock-2023-05-31`, as no Rust SDK version is older than API version `2026-10-21`.